**Q: I like the legal-builder-hub plugin, but some weeks I want every suggestion and other weeks I want none at all. Can I change how much it recommends?**

You can, through the new skill notifications setting that governs the related-skills-surfacer skill. It lives in the configuration file for the claude-for-legal legal-builder-hub plugin:

```
~/.claude/plugins/config/claude-for-legal/legal-builder-hub/CLAUDE.md
```

There are three options. **All** surfaces any match. **Matching practice profile** filters suggestions by your practice profile and is the default. **None** turns the skill off. For the weeks when you want everything, choose All, and choose None when you want no community skill suggestions.